**Why a federated token expires sooner than configured**

An access token from a Claude API federation rule may live for less time than the rule's setting. The lifetime is limited to twice the remaining validity of the assertion (the external JWT presented), and that limit never drops below 60 seconds. An assertion with 20 seconds left therefore yields a 60-second cap. In full, the cap is `max(60, min(token_lifetime_seconds, 2 × remaining assertion validity))` seconds. The setting is the optional `token_lifetime_seconds` parameter of the beta Create Federation Rule endpoint, with a minimum of 60, a maximum of 86400 and a default of 3600 (1 hour).